Two teams at a furniture maker share a Slack workspace, and each attached its own set of network rules for Claude. One set permits a supplier's API, the other forbids it. Calls fail, and adding a login for the supplier to the first set changed nothing.

Those sets are Claude Tag Bundles (the API is in beta, for Claude Enterprise organizations only). In an Anthropic-hosted environment, Agent Proxy decides at the first precedence level where a domain entry or Bundle credential matches. At that level a block entry wins: the request is refused even when an allow entry or a credential there matches too. The request passes when the only matches are an allow entry or a credential.

Both Bundles sit at the workspace level, so the block prevails. The developer can delete that entry, or attach the allowing Bundle to a specific channel, which is checked before the workspace.